**Three services, three languages (Python, TypeScript, C#), all calling Claude. How should each detect a status that has no exception named after it?**

Use the same pattern everywhere: catch a broader class, then compare the status it carries. A 402 billing error is a typical case. The class and the property differ by SDK:

- Python: catch `APIStatusError` and compare `status_code`.
- TypeScript: catch `APIError` and compare `status`.
- C#: catch `Anthropic4xxException` and compare `StatusCode`.

The TypeScript version inside a `catch` block looks like this:

```typescript
if (err instanceof Anthropic.APIError && err.status === 402) {
  // check payment details
} else {
  throw err;
}
```

These broad classes also match errors you weren't looking for, so rethrow or pass along anything whose status doesn't match.